**We run code from many different users in self-hosted Claude Managed Agents sandboxes, and we don't trust any of it. Is one shared environment enough?**

Consider splitting it. In Claude Managed Agents (beta), the environment service key (`ANTHROPIC_ENVIRONMENT_KEY`) is scoped to the work queue of a single environment. With one shared environment, that key reaches every session in it.

For untrusted code, think about provisioning a separate workspace and environment per trust boundary, for example per user. Each key is then limited to the sessions of its own boundary.

Claude Models on Google Cloud (Anthropic managed) differs: the worker's IAM role covers every workspace in the Google Cloud project, so separate workspaces don't confine it. Use a separate project for each untrusted workload there.